**Haiku 5.5 sits right on the line. Earlier or later for structured outputs?**

Earlier. The earlier-model rules for structured outputs, the Claude API feature that constrains output to a JSON schema, cover every model with a version number of 5.5 or lower, so 5.5 itself is in. Claude Haiku 5.5 and Claude Fable 5.2 both belong to the group, and so does Claude Mythos Preview.

These models still follow the general JSON Schema limitations of structured outputs, with three differences. They accept most nonstandard keywords such as OpenAPI's `nullable`, which later models reject with an error. Their output can differ from an `enum` or `const` value in capitalization. They also accept `"$ref": "#"` outside `$defs` and `definitions`, but produce an empty or invalid value there with no error.